`oauth2_jwt_bearer` is an `auth.type` for a Claude Tag Bundle credential in the beta Claude API. Claude Tag gets an access token with a signed JWT (RFC 7523) and sends that token. `token_endpoint` is the HTTPS URL that exchanges the JWT for the access token. Four fields set the JWT's claims:

- `audience` sets `aud`.
- `issuer` sets `iss`.
- `scope` sets `scope`, and null sends none.
- `subject` sets `sub`, and null sends none.

An Update Bundle Credential request that changes these fields must also include `private_key`.